**Before and after: a documentation search tool for a Claude API agent**

An internal engineering assistant has a custom search tool that accepts several sub-queries and prints one list for each. A passage matching two sub-queries is printed twice, and both copies are billed as input tokens.

Before:

```
query "rollback steps"
  [D4] To roll back, redeploy the previous tag...
  [D9] Rollbacks need on-call approval...
query "failed deploy"
  [D4] To roll back, redeploy the previous tag...
```

After:

```
[D4] (queries: "rollback steps", "failed deploy")
     To roll back, redeploy the previous tag...
[D9] (queries: "rollback steps")
     Rollbacks need on-call approval...
```

Three properties make the second format correct. Every passage is printed once. It is tagged with the queries that returned it. It keeps the label, here `[D4]`, by which Claude cites it.

One shortcut was rejected:

```
query "failed deploy"
  [D4] already shown above
```

Replacing a repeat with a pointer is unsafe, because the model may search again or drop facts it needed.

The merge operates inside a single search result. If `[D4]` also appeared in a result three turns ago, that earlier result is left exactly as it is. The team checked first how much input the repeats accounted for, since the change should be skipped when they are a small share of input tokens.

The same review covered the assistant's other tools, on the principle that a tool should return what was asked for and no more. A narrow accessor in the style of `get_policy(claim_id)` is preferred over a data dump in the style of `get_all_policies()`. The tool that lists deployments gained `limit`, `fields` and `date_range` parameters.